**Checking my notes on plugin-dev's mcp-integration skill: four server types explained, but sample configs for only three of them. Correct?**

Correct. The mcp-integration skill in Anthropic's plugin-dev toolkit for Claude Code plugins covers four Model Context Protocol (MCP) server types: stdio (local), SSE (hosted/OAuth), HTTP (REST) and WebSocket (real-time). Its three example configurations are for stdio, SSE and HTTP, leaving WebSocket out of that set. The skill also includes three reference docs, named server-types, authentication and tool-usage, and it triggers on phrases such as "add MCP server", "integrate MCP" and "configure .mcp.json".